Connectors link Claude to the tools you work in, so that it can work directly with your systems during a task such as building forecast scenarios. You add one connector for each tool you want Claude to use. Claude is more powerful with this direct access, and the permissions and access it receives remain under your control.